Classifying a large backlog of support tickets with Claude Sonnet 4.6 might use 20 million input tokens and 2 million output tokens. At base prices of $3 and $15 per million tokens, that totals $90. The same volume can be billed at $45, since both the input side and the output side are charged at half price when the requests go through the Batch API.